**Should my script treat `external_storage_in_use` as a hard failure and abort?**

Not automatically. For a customer-owned S3 bucket in `draining` status under Enterprise Frontier Safeguards (EFS, in beta), the first Admin API call to delete its External Storage (Anthropic's record of the bucket) returns a 400 error with that code. Have the script get the External Storage next and branch on `status.removal_started`:

- When it's `false`, the error's message says what to do, so surface that message to whoever runs the script.
- When it's `true`, the removal is underway and can't be undone. Send the delete again every few minutes until it succeeds.

Leave the bucket and Anthropic's access to it in place until the delete finishes.